**Q: What summary numbers will I see on the TRES reconciliation gaps dashboard?**

The HTML dashboard produced by the tres-recon-gaps skill in the TRES Finance plugin for Claude Code has five summary metric cards:

- net fiat gap
- positive gap count
- negative gap count
- asset group count
- pending transaction count

Positive gaps are those where the ledger has more than on-chain, and negative gaps are those where it has less. The skill also requires a sticky header that shows the target date of the reconciliation along with a refresh timestamp badge. Visually, the page follows a dark financial dashboard aesthetic.